**How many profiles a multi-team customer needs**

Suppose a customer has three teams using a product that bills Claude API requests through Linked billing, a beta feature. Team count doesn't settle how many customer records the developer needs; organization count does. Three teams inside one Claude organization need a single record, while three teams with three organizations need three. Since the customer picks the organization during approval, the developer should ask about this arrangement. Each such record is a user profile in the developer's own organization.